A warehouse agent written in Python uses one Pydantic model in two ways: as the shape of Claude's final report and as the input of a restock tool marked `strict: true`. The model carries a custom `x-order` keyword through `json_schema_extra`. The report request succeeds, and the tool request returns a 400 error.

The difference lies in what the SDK does to the schema. For JSON outputs, the Python and TypeScript helpers for Claude structured outputs move nonstandard keywords, meaning those outside JSON Schema, into `description`. Strict tools and raw schemas get no such treatment and keep the keywords, most of which the API rejects by name.

The developer should delete `x-order` from the restock tool's schema before sending it. The same cleanup applies to any schema passed raw.